**Message to the database team: what we need before self-hosted Claude Managed Agents 0.20.0**

Hi all, our servers reach the database through PgBouncer in transaction mode, and we have three requests.

**Please hold the PgBouncer upgrade.** In transaction mode, 0.20.0 needs PgBouncer 1.26 or later, or agents' sessions can end permanently. The release that we run now can stall behind 1.26 or later, so upgrading the pooler first isn't safe either. We will leave transaction mode before our upgrade, using a direct connection or session mode. Once we're sure that we'll keep 0.20.0, we can return to transaction mode on 1.26 or later. The same constraint covers Azure's built-in PgBouncer.

**Please confirm how each login authenticates.** One of our strings contains `channel_binding=require`. If that login uses a token, or any method besides a SCRAM password, we have to delete the parameter or the upgraded server won't start. We're also replacing `ssl` with `sslmode`, which is the parameter required for TLS.

**Please check hosts and ports with us.** The upgraded server starts only if:

- each string names its host, either directly, in its PostgreSQL service file, or through `PGHOST`;
- a string gives one port in total or one port per host;
- the query of a URL (everything after `?`) doesn't give a user, password, host, port, or database that differs from the rest of the URL.

One URL names a database in its query that differs from the one earlier in the URL. We'll keep the query's value and delete the other.

The login, TLS, host, and port rules hold whichever release an upgrade starts from.